# Workflow note: making product research repeatable in Claude in Chrome

**Situation.** Someone researches purchases regularly: laptops one month, a TV or a vacuum the next. The products change, while the routine stays much the same.

**The routine.** Claude in Chrome, Claude's browser extension, can carry out each stage in the browser.

1. *Build the table.* Claude reads specifications from the product pages open in separate tabs, arranges them under uniform columns and places the comparison in a Google Doc, which spares the researcher the tab-hopping.
2. *Extend it.* When another candidate turns up midway, Claude folds it into the same document and refreshes the comparison, so earlier work is kept.
3. *Price the choice.* After a product has been selected, Claude checks several retailers to see which one sells it for the least right now.

**Saving the directions.** Instructions that will be reused are worth storing, and the method depends on the interface.

| Interface | What is saved | How to save it |
|---|---|---|
| Claude in Chrome generally | A skill | Ask Claude to save the workflow as a skill |
| Classic side panel, for those who still have it | A shortcut | Click the shortcut icon below a previous prompt |

**Reusing a skill.** At the start of the next round of research, typing "/" and selecting the saved skill has Claude follow the same directions as before. The researcher supplies the new products, and the comparison template doesn't need to be written out a second time.